The Box connector for Claude, which connects Claude to enterprise content in Box, provides three search tools and a folder listing tool. Two of the search tools target files: `search_files_keyword` and `search_files_metadata`. The third, `search_folders_by_name`, targets folders. The listing tool is `list_folder_content_by_folder_id`. Administrators manage which tools are available to users.